# On-call handoff: operating a verifier for Claude Managed Agents grants

Our authorization server accepts workload authorization grants, which are JWTs that Anthropic signs to identify an agent in Claude Managed Agents. The feature is in beta and available by request. Three properties of these grants matter during a shift.

**Recognize the token first.** Decode the header and claims. A Managed Agents grant has `typ` set to `oauth-wag+jwt` in the header and `platform` set to `managed_agents` in the claims. The header also carries `alg`, currently `ES256`, and a key ID in `kid` that looks like `key-...`. Claude Tag's tokens use a different format and don't pass the checks for these grants.

**Expect the keys to change.** Anthropic rotates its signing keys, so the verifier needs two refresh triggers:

1. A regular refresh of the key set.
2. A refresh whenever a grant's `kid` isn't one that we recognize.

An unknown `kid` on a grant from a stored customer issuer, the Anthropic URL in `iss` that identifies the customer, should lead to a key refresh. If `iss` matches no stored issuer, don't fetch keys for it.

**Remember the short window.** Expiry comes 45 seconds after issue at the latest. As an illustration, a grant with `iat` 1796745600 can have `exp` 1796745645 and `nbf` 1796745585, which puts the start of validity 15 seconds before issue. The verifier checks that the current time falls between `nbf` and `exp`. If it also checks `iat`, it should allow a few seconds of clock skew. A grant copied into a ticket will have expired by the time anyone reads it.